Collecting every message batch from the Claude API means reading across pages, since its list methods are paginated. With the Anthropic TypeScript SDK, you don't have to track those pages yourself. Iterate over the list call, and additional pages are fetched automatically while your code sees one item at a time. The construct that provides this behavior is `for await ... of`:

```typescript
for await (const messageBatch of client.messages.batches.list({ limit: 20 })) {
  console.log(messageBatch);
}
```